**Editor's comments on a draft adoption memo**

The memo draws on the Claude Enterprise Analytics API for an organization that uses customer-managed encryption keys (CMEK) and runs Cowork sessions in the cloud, meaning in Anthropic-managed environments and not on users' machines. Three claims need to come out.

> "Claude Code produced no commits or code changes this month and only a handful of pull requests."

This reads `commit_count`, `lines_of_code` and `pull_request_count` from `claude_code_metrics.core_metrics` in user activity. With CMEK, Anthropic excludes some Claude Code and Cowork details from analytics to protect our data. The first two fields can be zero regardless of real work, and the third can undercount. They can't serve as a measure of how much we use Claude Code.

> "Staff rarely use the skills we published."

For a CMEK organization, a skill started by typing a slash command like `/skill-name` in Claude Code or Cowork goes uncounted, both in skill usage and in user activity's Cowork skill counts. The skills that do register are those Claude invokes without a slash command, so this figure understates use whenever people type the command.

> "Cowork connector calls surged in the second week of November 2026."

The chart plots `connectors_used_count`, which covers successful connector calls in cloud sessions. For dates ahead of November 9, 2026, most of those calls are left out of both `cowork_metrics` and `chat_cowork_unified_metrics.sessions`, and those dates were not restated. A rise on November 9 appears without any change in use, so remove the before-and-after comparison. Please also drop the remark about the dip on the final day, because the latest available day can be low until the next day's data arrives.